**Bug hunt: an image block that mixes two source forms**

A developer working with the Claude API in TypeScript wants Claude Opus 5.6 to look at a PNG stored beside the project. The draft block reads:

```typescript
// Draft with mistakes
{ type: "image", source: { type: "url", media_type: "image/png", url: "image.png" } }
```

The outer layer is right: an image block is `{ type: "image", source: {...} }`. The trouble is inside `source`, which has two forms that the draft blends together.

| Form | Fields | Meant for |
|---|---|---|
| URL | `type: "url"`, `url` | an image at a web address |
| Base64 | `type: "base64"`, `media_type`, `data` | bytes sent within the request, such as a local file |

**Mistake one.** `"image.png"` is a path on disk and not a web address, so the base64 form is the one that fits.

**Mistake two.** The URL pattern has no `media_type`. That field sits next to `data` in a base64 source, where `"image/png"` labels a PNG file.

**Mistake three.** The file is never read. Its contents must be loaded and encoded as base64 text to fill `data`.

The corrected request:

```typescript
import fs from "fs";

const imageData = fs.readFileSync("image.png").toString("base64");

const response = await client.messages.create({
  model: "claude-opus-5-6",
  max_tokens: 16000,
  messages: [
    {
      role: "user",
      content: [
        {
          type: "image",
          source: { type: "base64", media_type: "image/png", data: imageData },
        },
        { type: "text", text: "What's in this image?" },
      ],
    },
  ],
});
```

Had the picture been published online, the fix would have gone the other way: drop `media_type` and supply a full address such as `"https://example.com/image.png"`.